Kwame's team keeps written procedures for agents, such as how to draft release notes, inside their GitHub repository. Whenever he starts a hosted agent he copies those procedures into the prompt, and the copies drift out of date.

Claude Managed Agents can pick up a repository's skills automatically. According to the Claude Cookbook recipe "Skills: pick up a repo's .claude/skills automatically" (July 2026), mounting a GitHub repository causes its root `.claude/skills` directory to be discovered at session start and injected into the agent. Kwame should therefore keep the skills in that directory at the repository root and mount the repository. When a request matches a skill's description, the agent uses a read-then-follow protocol: it reads the skill, then follows it. The recipe also teaches the layout and lifecycle rules.